**My understanding is that the sample report in claude-code-monitoring-guide breaks acceptance rate down by tool and doesn't just give one overall number. Correct?**

Correct. The usage metrics part of the sample Claude Code Productivity Report lists an overall tool acceptance rate of 78% and then per-tool rates for three tools: Edit at 81%, MultiEdit at 92% and Write at 65%. Beside those it gives a session count of 42 and an average session duration of 28.5 minutes. A pie chart shows tool usage distribution across five tools: Edit (356), MultiEdit (128), Write (73), Read (892) and Bash (204). Read and Bash appear only in that chart and have no acceptance rate listed. Every figure is sample data.